Claude Fable 5.1's prefix-check rules carry over to Claude Fable 5.2 and Claude Mythos 5.2 with a single change. The prefix check is the Claude API test that the history before a replayed `thinking` block was not edited, and `prefix_mismatch_behavior` selects the response to a failure. With that field unset, Claude Fable 5.1 may return a 400 for an edited history, though it is not certain to. The two 5.2 models always return the 400 in that case.